The close-management skill in Anthropic's finance plugin defines five statuses for month-end close tasks. Not Started means the task has not begun and may be waiting on dependencies. In Progress means someone is actively working on it. Complete means the task is finished and has also been reviewed or approved. Blocked means it cannot proceed because of a dependency, missing data or an issue. At Risk means the task is in progress but may not meet its deadline.